**Why the script behaves more cautiously than the terminal**

Samir's interactive Claude Code sessions start in auto mode, where a classifier model reviews actions. He moved the same task into a script using `claude -p`, set no mode, and found that it started in Manual mode.

That is the built-in behavior. For `claude -p` runs and Agent SDK runs, the built-in starting permission mode is `default`, the config value for Manual mode. The same holds when any settings file sets `disableAutoMode` to `"disable"`, which also affects terminal and VS Code extension sessions.

A flag ranks above the built-in default, so Samir can request auto mode explicitly:

```bash
claude -p "Run the test suite and fix any failures" --permission-mode auto
```

If a settings file turns auto mode off, or the model doesn't support it, the run starts in Manual mode anyway.